**`user.id` on `anthropic.session.turn`**

`user.id` appears on the Claude API's `anthropic.session.turn` OpenTelemetry span only when every message in that Managed Agents turn has the same user ID. A turn is the agent's work on a session thread for one trigger, and it can read several messages. Once a message with a different ID has arrived, the spans beneath the turn also stop carrying `user.id`.